Kai Zhou, a staff software engineer at Nuro, described an overnight run in Claude Code's auto mode, the setting in which a classifier checks actions instead of prompting the user for approval. "The other day, I kicked off an agent at 10 p.m. and it kept running until 5 a.m.—and it gave me three PRs in the morning," he said in Anthropic's August 7, 2026 article. PRs are pull requests. He added: "Only auto mode enables this kind of workload."